# Decision guide: which Claude Cowork feature fits the analytics job

Claude Cowork has several features for analysts who answer data questions from the business. Match the situation to the feature.

**You want ready-made data skills.** Add the Data plugin. Its skills cover SQL generation, table profiling, dashboard specs and metric narratives, and they are already set up to read a data model and query it. If an admin manages plugins and Data isn't available to you yet, carry on without it, because a plain prompt in Cowork still handles an ad-hoc question.

**You need to learn what a table holds.** Run `/explore-data` from the Data plugin, which profiles the table and summarizes its contents.

**You want the query delivered with the answer.** Use the Databricks connector, through which Cowork reads the semantic layer and runs SQL against the lakehouse.

**The semantic model doesn't cover the question yet.** The optional Snowflake connector lets Cowork query the warehouse directly.

**Questions reach you regularly.** Take the working folder that holds your schema export or dbt models, metrics library and data dictionary, and create a Cowork project from it. Your naming conventions and certified-metric list then stay attached.

**The requests channel never goes quiet.** Create a recurring task by typing `/schedule` in the prompt or opening Scheduled in the Cowork sidebar. This one runs the Data plugin's SQL-writing skill, `/write-query`, on each new question and leaves a draft for you to check:

```
/schedule Every hour, check #analytics-requests for new questions, run /write-query on each one, and write the draft answer to Analytics/Inbox/<thread-id>.md for me to review before it goes back.
```